**Tenant ID, Authorization URL and Token URL**

**Tenant ID**, **Authorization URL** and **Token URL** are extra OAuth fields under **Bring your own client** for a Claude Desktop managed MCP server. **Tenant ID** holds the Directory (tenant) ID of a single-tenant Microsoft Entra app and requires **Scope**. A GCC High or DoD tenant is the exception: leave **Tenant ID** empty and enter the issuer `["https://login.microsoftonline.us/<tenant-id>/v2.0"]` in **Authorization server**. **Authorization URL** and **Token URL** are HTTPS endpoints, always set as a pair, for an identity provider that publishes no discovery document.